**Worked example: checking a plugin from a script with Claude Code 2.1.323**

Suppose a developer maintains a Claude Code plugin that has a TypeScript hooks module, some `userConfig` options, and a mod with an `engine.create` hook and a pane. She wants a script to catch problems before release.

**Step 1: validation.** In 2.1.323, `claude plugin validate` type-checks the hooks module. Imagine the check turns up a finding. On its own the finding is a warning, so she adds `--strict` to have the command fail on it:

```bash
claude plugin validate --strict
```

Validation also lists the `$` nouns that her mod's `engine.create` hook adds, withholds or replaces, which she compares with what she intended.

**Step 2: installation.** Her script installs the plugin with `claude plugin install --json` and reads `unsetOptionCount` from the result. That field, new in this version, counts the `userConfig` options not yet set. With two options still unset, the count is two.

**Step 3: a headless run.** She tries the plugin in a `claude -p` session, where one hook runs for a long time. Claude Code 2.1.323 emits a progress heartbeat every 30 seconds while hooks run long in `claude -p` and SDK sessions. Its purpose is to keep a host such as Claude Desktop from ending the turn as hung, once that host includes this version.

**Step 4: the pane.** Last, she updates the mod to read `isPromptCovered`, a prop added in 2.1.323 to those the pane is drawn with. It tells the pane when the prompt is covered by a dialog or by a field above it.